An agent working across multiple sessions benefits from a record of completed work and from checkpoints it can restore. One tool supplies both, and Claude's latest models (the guidance covers current models, Claude 4.6 and later among them) are especially good at using it to follow state from one session to the next. That tool is git, and using it for state tracking is a recommended practice for long-horizon Claude tasks.